A sailing school keeps everything on Azure, and its PHP course-booking site is about to draft confirmation emails with Claude. The developer has set the key on the server and now needs to tell the code where to send requests.

Anthropic's PHP SDK reaches Microsoft Foundry through `Foundry\Client`, which cannot be built without a destination: either `baseUrl` or `resource` is required. Its constructor is private, so `new` is unavailable and the factory method `fromEnvironment()` does the construction.

```php
use Anthropic\Foundry;

$client = Foundry\Client::fromEnvironment(
    baseUrl: 'https://<resource>.services.ai.azure.com/anthropic/v1',
);
```

The school fills in the `<resource>` placeholder with its own value. The key is not part of the call, since the client reads it from `ANTHROPIC_FOUNDRY_API_KEY`. Through at least SDK 1.22.0, this client has no `->beta` and doesn't take `StructuredOutputModel` classes, the SDK's structured output helpers.